**Q: A colleague says MCP extensions didn't exist before the 2026 protocol version, but I'm sure I've seen them in older handshake logs. Who's right?**

You each have part of it. Extensions, the optional additions to the Model Context Protocol specification, became an official part of the protocol in version `2026-07-28`. They were in use before that, though: many SDKs, clients and servers already negotiated extensions on `2025-11-25` and earlier during the `initialize` handshake, through `params.capabilities.extensions` in the request and `result.capabilities.extensions` in the response. That explains your logs.

Your colleague's point holds in the formal sense. On those earlier versions the `extensions` field is not part of the published schemas, and supporting it isn't required for conformance.